**When Claude edits the script that guards its own actions**

Jonas, a backend developer, wrote a small shell script that inspects each command before Claude runs it and rejects the ones he dislikes. The script sits in his project folder. He works in Claude Code's auto mode, where actions are checked automatically, and he wondered whether an edit by Claude to that very script would be looked at.

Such edits are checked as of Claude Code 2.1.346, released December 11, 2026. That version changed auto mode to check Claude's edits to scripts that the user's `PreToolUse` and `PermissionRequest` hooks run. A hook is something the user configures to run at a given event, and Jonas's script is the one his `PreToolUse` hook runs.

To get this behavior he needs 2.1.346 or later, which `claude --version` confirms. The change names auto mode and scripts run by those two hook types.